The **One-time sign-in codes** toggle is in **Organization settings > Capabilities** on Team and Enterprise plans. It decides whether Claude can find sign-in codes in connected apps, it applies to every member of the organization, and it covers passcodes too. With the toggle off, users are still able to type a sign-in code by hand, but Claude can't find a passcode for their approval. A Claude desktop app that's already running can take up to an hour to pick up a change.